A search for TODO comments across a game studio's codebase returns far too many lines to review at once. The tools programmer wants the agent to work through them fifty at a time.

The `Grep` tool in the Claude Agent SDK for Python (a regular-expression search over files) supports paging through two optional integer inputs. `head_limit` limits output to the first N lines or entries. `offset` skips the first N lines or entries, and the skip happens before `head_limit` is applied. The third batch of fifty looks like this:

```python
{
    "pattern": "TODO",
    "output_mode": "content",
    "offset": 100,
    "head_limit": 50,
}
```

The output records what happened. `appliedLimit` is present when `head_limit` truncated the result, which tells her that more results remain, and `appliedOffset` is present when an offset was applied.